One company runs three assistants with live commentary: a fleet-routing agent on Claude Opus 5, a claims helper on Claude Sonnet 5.5, and a forecasting tool on Claude Opus 4.6. After all three move to Claude Opus 5.6, the commentary thins out and monitoring records no failure.

An interface can lose this content with no error, because Claude Opus 5.6 returns empty `thinking` blocks by default. Earlier models differ:

- Claude Opus 5, 4.8, 4.7, 4.6, 4.5, 4.1 and Claude Sonnet 5 return all text between tool calls in `text` blocks.
- Claude Sonnet 5.5 with `between_tools` thinking returns a summary in each progress update, meaning longer text between tool calls.
- Claude Opus 4.6, 4.5 and 4.1 with thinking on summarize their reasoning by default.

Setting the `display` field of `thinking` to `"summarized"` brings summaries of both. The beta value `"updates"` covers progress only and needs the `thinking-display-updates-2026-08-18` header.